**Three configurations came out basically level in my Claude API latency search. Can I go with my gut?**

Use the rule you already wrote. A measured latency search sets down five decision rules once the baseline (your current setup) has run, and one of those rules settles ties. Apply it, and keep the other tied configurations visible in the report. The search ends with two results, the fastest eligible configuration at no more than today's cost per task and the fastest within the cost limit, and each is listed with its set of tied configurations. If a latency target was given, state for each result whether it meets that target.